**The `type` of `stop_details.resumption`**

`stop_details.resumption` has a `type` that sets the next step after a Claude Messages API response stops with `server_timeout`. That stop reason goes only to requests that enable Resumable Messages (beta), and it means the API ended the request at or before its server timeout. A `type` of `available` means the object holds a token, and the application resumes the turn with it. Any other `type` is the case where the response has no resumption token.